A platform manager is estimating the bill for an AI-driven port and wants real usage figures from finished projects before he sets aside money.

Anthropic published two reference points in its July 16, 2026 article on code migrations with Claude Code. The Bun migration from Zig to Rust, which produced a million lines of code, consumed 5.9 billion uncached input tokens and 690 million output tokens. At API pricing, that came to around $165,000. Mike Krieger's port of a Python codebase to 165,000 lines of TypeScript was far smaller in consumption: its main portion was 27 million tokens. The 27 million figure covers only the main portion of that port. The two projects show how widely token use can vary from one migration to another.